Unit tests for a print shop's alerting code need a realistic sample of a failed start, and the developer would rather not break the weekly proofing agent to get one.

In Claude Managed Agents (beta), each attempt by a scheduled deployment to start a session on its cron schedule produces a deployment run record. This documented example of a failed run works as a fixture:

```json
{
  "type": "deployment_run",
  "id": "drun_01abc124",
  "deployment_id": "depl_01xyz",
  "trigger_context": { "type": "schedule", "scheduled_at": "2026-05-09T00:00:00Z" },
  "session_id": null,
  "error": {
    "type": "environment_archived_error",
    "message": "environment `env_01abc` is archived"
  },
  "agent": { "type": "agent", "id": "agent_01ghi789", "version": 3 },
  "created_at": "2026-05-09T00:00:01Z"
}
```

Here `session_id` is `null` because session creation was rejected, and `error.type` names the cause while `error.message` identifies the archived environment. The `trigger_context` holds the scheduled time. The `agent` object records the agent's `type`, `id` and `version`, and `created_at` timestamps the record. A successful run would contain a session ID.